Seeing that Claude Haiku 4.5 took the `code_execution_20260120` tool version without complaint, the developer of a pet-sitting marketplace concluded that the model could script calls to the sitter availability tool. That conclusion is wrong.

The capability in question is programmatic tool calling on the Claude API, where Claude's code calls a developer's tools from a code execution container. Claude Haiku 4.5 accepts `code_execution_20260120` and later tool versions, yet it does not support programmatic tool calling. Acceptance of the tool version is therefore not a usable test.

The check to run before sending a request is on the Models API: read the model's `capabilities.code_execution.supported` value, which shows whether it supports the feature. If the marketplace wants to stay with a Haiku model, `claude-haiku-5-5` is supported.